**Readable formulas, cleaner copying and a tidier project list**

A physics graduate student writes simulation code with Claude Code in Claude Desktop. He pastes equations into another tool to read them, drags the cursor carefully across long snippets to copy them, and scrolls through an unordered list of thesis projects.

Claude Desktop v1.11187.4 (2026-06-05) added features for each chore. In Claude Code transcripts, it brought:

- math rendering for both inline and block expressions;
- triple-click to select a whole code block;
- right-click menu actions to copy a code block or inline code.

In the Claude Code sidebar, it added drag-to-reorder and A→Z sorting for projects.

On that version or later, the student reads equations where they appear in the transcript, right-clicks a snippet to copy it, and either drags his active project to the top or sorts the list alphabetically.